**Q: To make my point on the MCP Auth IG call, I'd like to mention some internal business details my company hasn't published. Is that okay if it's relevant to authorization?**

Leave those details out. Competitively sensitive or non-public business information is out of scope for the Authorization Interest Group of the Model Context Protocol (MCP), per the MCP Antitrust Policy. You can still make the technical point. Deployment experience is in scope, including where the MCP authorization spec falls short and what an authorization server or identity provider can or cannot implement. Present it in those terms on the call or in the `#auth-ig` Discord channel, without the unpublished business information.